How likely a misstatement is, how large it could be, and whether compensating controls exist are the three considerations Claude weighs when a control falls short in SOX testing. The shortfall in question is a control that leaves management or employees unable to prevent or detect misstatements on a timely basis. The sox-testing skill, in the finance plugin of Anthropic's knowledge-work-plugins GitHub repository, calls this a Deficiency, one of three categories alongside Significant Deficiency and Material Weakness. The skill assists with compliance workflows and gives no audit or legal advice.